**I ran Anthropic's Python effort comparison unchanged and my token counts don't match the published ranges. Did I break something?**

A mismatch is no sign of a bug. The sample code sets `model="claude-opus-5-6"`, but the published token counts are ranges from three runs on Claude Opus 5.5. Running the code as written therefore measures a different model from the one behind the figures, and each model is calibrated differently for effort, the setting that decides how many tokens Claude spends on a response.

Counts depend on both the prompt and the model, and they also move between runs: on Claude Opus 5.5, `high` used anywhere from 19 to 116 thinking tokens across those three runs. Rely on averages from many of your own prompts on the model you use.